Who insures a motor carrier, with policy detail for BIPD primary/excess, cargo and trust, is one part of what Claude can retrieve for a FlitIQ Pro or Team subscriber. The rest is the carrier's identity, its CSA BASIC scores, its recent inspections and recent crashes, and its operating authority per docket. The marketplace listing attributes all of this data to the FlitIQ — FMCSA Carrier Intelligence MCP plugin.